A revenue cycle manager at an imaging center is planning a sandbox trial. She would like procedure codes for scans to come through a connected lookup if possible, and she asks her engineer whether that connection is mandatory or merely available.

For CPT, it is optional. The `procedure-coding` skill in Anthropic's Claude for Healthcare plugin uses a connector called `cpt_codes` if one is configured. That connector has two tools:

```
cpt_search_codes
cpt_lookup_code
```

Her engineer can configure the connector or leave it out. With it left out, the skill still proposes CPT codes, drawing on model knowledge and flagging them as pending verification against the user's licensed CPT source. HCPCS Level II is stricter, because its `hcpcs_codes` connector is required. The plugin is experimental and not validated for clinical use, so the manager keeps qualified reviewers on whatever the trial produces.